Monitoring refusal fallback on Claude Platform relies on two logs and one alert. Fallback means sending a request to another model after a safety classifier declined it. The first log records each refusal, the response whose `stop_reason` is `refusal`. The second records each response that a fallback model served. The alert watches the gap between the two counts. Error rates can't replace these logs, because refusals aren't included in them.